# Decision guide: browser toolset or computer toolset?

The Claude Messages API offers two toolsets, each declared as a single nameless entry in `tools`. The type `computer_toolset_20260801` declares the computer tool family, and `browser_toolset_20260801` declares the browser family. In both cases the model is served the family's tool, with any members (individual operations) disabled through `configs` removed from its schema. Comparing the member names that `configs` accepts shows which family covers a task.

**The task involves tabs or navigation.** Choose the browser toolset, which has `navigate`, `new_tab`, `close_tab`, `list_tabs` and `switch_tab`. The computer toolset has no keys with those names.

**The task involves page, console or network content.** The browser toolset includes `find`, `read_page`, `get_page_text`, `read_console` and `read_network`, along with `screenshot` and `zoom`. Of these seven, only `screenshot` and `zoom` also exist in the computer toolset.

**The task needs pointer actions.** The families largely overlap. The browser set has `left_click`, `right_click`, `middle_click`, `double_click`, `triple_click`, `left_click_drag`, `left_mouse_down`, `left_mouse_up`, `mouse_move`, `hover`, `scroll` and `scroll_to`. The computer set has the same names except `hover` and `scroll_to`.

**The task needs `cursor_position`.** That key belongs to the computer toolset and is not among the browser members.

The computer toolset's full list of 17 overridable members is `type`, `cursor_position`, `double_click`, `hold_key`, `key`, `left_click`, `left_click_drag`, `left_mouse_down`, `left_mouse_up`, `middle_click`, `mouse_move`, `right_click`, `screenshot`, `scroll`, `triple_click`, `wait` and `zoom`.

The minimal declarations are:

```json
{ "type": "computer_toolset_20260801" }
```

```json
{ "type": "browser_toolset_20260801" }
```